**Are the terminal and `--web` views equivalent?**

*I assumed the browser version is the same thing with nicer fonts.*

For steering they match, but for multiagent coverage they don't. With `ant beta:sessions connect` (`ant` CLI 1.32.0 or later), both views let you send messages, interrupt the agent, and allow or deny tool calls.

The gap appears in multiagent Claude Managed Agents sessions, where one agent delegates to others. The terminal follows only the primary thread, which includes the messages exchanged between the agent that the session runs and the agents it delegates to. The browser viewer follows every thread:

```bash
ant beta:sessions connect sesn_011CZkZAtmR3yMPDzynEDxu7 --web
```